Hana keeps a tally on a sticky note of how long she has been coding with Claude Code, hoping to avoid being cut off in the middle of a database change. The product offers better signals than her tally.

Before a usage window runs out, Claude Code can warn her that most of it is used, with a message like this:

```text
You've used 85% of your session limit · resets 3:45pm
```

To watch the remaining allowance, she can add the `rate_limits` fields to a custom status line, the configurable status display in Claude Code. When she works in the Claude Desktop app, she can click the usage ring. Either one lets her check what is left before she begins a large task.